A computing student named Tomás is building a first prototype in which a helper watches a visitor's web page live. He wants the shortest configuration that gets him going, with the visitor able to draw on the screen.

For the Zoom Cobrowse SDK, the get-started guide in the partner-built Zoom plugin for Claude shows a minimal settings object with two keys. `allowCustomerAnnotation: true` lets the customer, the visitor whose page is shared, draw. `piiMask` controls data masking, which hides fields from the agent, and here it is set to `maskType: 'all_input'`.

```javascript
const settings = {
  allowCustomerAnnotation: true,
  piiMask: { maskType: 'all_input' },
};

ZoomCobrowseSDK.init(settings, function ({ success, session, error }) {
  if (!success) console.error("SDK init failed:", error);
});
```

The object goes in as the first argument of `ZoomCobrowseSDK.init`, and the callback follows as the second.